**Concurrent HD stream limits in the Zoom Video SDK**

The Zoom Video SDK enforces strict limits on concurrent HD streams, according to the HD Video Resolution guide in the partner-built Zoom plugin, which is part of Anthropic's knowledge-work-plugins repository. At 720p the maximum is 2 streams, and attempting a third results in `Errors_Wrong_Usage`. At 1080p the limit is a single stream, so only one 1080p video can be rendered at a time.